**Q: Could someone post a whole, working Python entrypoint file for the container? All I find are fragments.**

Here is the full in-sandbox worker for a self-hosted Claude Managed Agents (beta) session:

```python
import asyncio
import contextlib
import signal
from anthropic import AsyncAnthropic
from anthropic.lib.environments import EnvironmentWorker


async def main() -> None:
    async with AsyncAnthropic() as client:
        worker = EnvironmentWorker(client, workdir="/workspace")
        task = asyncio.create_task(worker.handle_item())
        loop = asyncio.get_running_loop()
        for signum in (signal.SIGINT, signal.SIGTERM):
            loop.add_signal_handler(signum, task.cancel)
        with contextlib.suppress(asyncio.CancelledError):
            await task


asyncio.run(main())
```

Called with no arguments, `handle_item()` reads the forwarded `ANTHROPIC_*` variables and authenticates with `ANTHROPIC_WORK_SECRET`, the session's secret. Keep the signal handlers. When the container is stopped, they cancel the task, and that cancellation lets the worker upload changed memory files and remove the store directories before it exits. To run on the secret alone, the worker needs Python SDK 1.5.0 or later.